**Q: We run Claude Code self-hosted with runners that start on demand. How do I get warned when people's sessions just sit in the queue?**

Load the Prometheus alert `ClaudeOrchestratorSessionsWaiting`. It is for setups where the autoscaling orchestrator starts runners (the processes that execute Claude Code cloud sessions on your hosts) as sessions queue. The alert has severity `warning` and fires when the number of sessions waiting for a runner stays above 0 for 10 minutes.

Zero isn't the right line for every fleet. If some session is always waiting in yours, raise the `> 0` at the end of the expression above the number you usually see. Self-hosted environments are in public beta on Team and Enterprise plans.